**Second pause: new message or the same one?**

The same one. A turn on the Claude API can pause again after being resumed, and the new response may bring more complete blocks along with a fresh token. Adding a second `assistant` entry to `messages` for those blocks would be a mistake. They go into the `assistant` message already at the end of `messages`, and the request carries the fresh token. Resumable Messages, in beta, accumulates all responses of a turn in that single message.